Noah joined a team whose Claude Code setup includes hooks he didn't write. During an auto mode session, a few calls in a row are denied, beginning with `a hook changed this call's input after auto mode reviewed it`. His instinct is to stop everything and start disabling things.

Usually there is no need. The denial means a hook or mod modified a call's input after the server's review, which left the review out of step with what would run. Claude can send each denied call again, and the server then reviews it.

Noah's part is small: if a permission prompt opens, he answers it. There is one exception. If Claude says in its reply that auto mode couldn't check the call, he has to stop the change or approve the call himself, and then ask Claude to try the call again.